Explaining the same research to Claude again and again, keeping up with new papers, and judging whether a new model helps with one's own work each have a matching project in one Claude Academy course. The repeated explanation is replaced by a workspace where Claude already knows the research. A weekly reporting agent finds the field's new papers. A five-task benchmark tests new models. Learners build all three in AI Fluency for Scientists (beta).